**Glossary: six terms for moderating user content with the Claude API**

**`unsafe_categories`.** The collection of category names accepted by Anthropic's Python function `moderate_message`. Claude sees only the labels and decides whether a message violates any of them.

**`unsafe_category_definitions`.** A mapping, written in Python as a dict, whose keys are category names and whose values are detailed definitions. It takes the place of `unsafe_categories` in the function `moderate_message_with_definitions`, and that swap is what separates the two functions. Each name travels into the prompt together with its definition.

**Defining topics.** An advanced strategy for complex moderation scenarios, where standard prompt engineering has not given enough performance. The developer spells out the meaning of every unsafe category and supplies phrases related to it, in addition to listing the names.

**Risk level.** A number that replaces a yes-or-no verdict. The example function `assess_risk_level` uses 0 for no risk, 1 for low, 2 for medium and 3 for high. Its prompt combines the message, the unsafe categories and instructions for evaluating risk, and Claude is told to answer with a JSON object holding the level, the violated categories and an optional explanation. A larger system can use the number to filter content automatically or to flag a comment for a human reviewer.

**Flagged-content analysis.** The production habit of recording which types of content the system flags. The record exposes trends and shows where the system could be improved.

**Continuous evaluation.** Regular measurement of a deployed moderation system with metrics such as precision and recall. Moderation is a classification problem, so classification metrics apply. The results feed repeated refinement of three things: the moderation prompts, the keywords and the assessment criteria.